**The `input_type` argument for embeddings**

`input_type` is an argument passed when creating embeddings, and it specifies the type of input text being embedded. It takes one of two values, `"query"` or `"document"`. This description comes from the evaluation recorded in the Claude Cookbook guide to retrieval augmented generation (RAG), published July 2, 2024, a guide that builds its RAG system for Claude on embeddings from Voyage AI.

```python
input_type="query"
input_type="document"
```